Giving Claude a team's tools in one Slack channel starts with finding the ID that the Claude Tag API (beta, Claude Enterprise only) uses for that channel. It begins with `slch_`, and it is not the ID that Slack assigns. Pair it with the `capp_` ID of the Bundle, the named set of access being granted, and pass both from Python to `bundles.targets.create` as a `slack_channel` target.

```python
client = anthropic.Anthropic()

channel_target = client.beta.organization.claude_tag.bundles.targets.create(
    "capp_011CZkZjLP1cWxj5EtMmdgbq",
    target={"type": "slack_channel", "slack_channel_id": "slch_011CZkZmRt4vNq8sHbYw2KdX"},
)
```